429, 500 and 529 are the retryable HTTP status codes of the Claude API. A 429 carries the type `rate_limit_error` and can be retried when its cause is too many requests, but not when a monthly spend cap caused it. A 500 carries `api_error` and points to an Anthropic service issue. A 529 carries `overloaded_error` and means that the API is temporarily overloaded.